Overwriting the stored credential in place was the first idea of an engineer at an auction house, who handles the Kubernetes secrets for a lot-appraisal assistant by hand.

On a Helm install of a Claude Enterprise MCP tunnel where you create the connect token's Secret yourself, a replacement token goes into a new Secret:

```bash
(
  printf 'Connect token: '; read -rs TOKEN; echo
  [ -n "$TOKEN" ] && printf %s "$TOKEN" |
    kubectl -n mcp-tunnel create secret generic "tunnel-connect-$(date +%Y%m%d%H%M)" \
      --from-file=connect-token=/dev/stdin
)
```

`read -rs TOKEN` takes the token at a prompt, and `[ -n "$TOKEN" ]` means that an empty entry creates nothing. The Secret lands in the `mcp-tunnel` namespace, named `tunnel-connect-` plus a timestamp, and `kubectl` prints that name. It is needed next, for `tunnel.connectTokenSecret`.

An install with another name replaces `mcp-tunnel` with it. If a secrets tool writes the token, keep the existing Secret and restart the pods instead.